**Q: What is Qlane? I noticed it while browsing the Claude marketplace.**

Qlane is a testing connector listed in the Claude marketplace. It runs an app and tests it in a real browser. Its tagline sums up the division of labor it has in mind: "AI writes your code. Qlane runs the app and tests it."

The listing describes work that is done from a conversation: setting up testing for a repository, turning a diff into a test plan, starting test runs, and reading what a run found. The listing page carries an "Add to Claude" button and names the tools that the connector provides, such as `create_project` and `get_test_result`.